**Tool calls, text and breakpoints survive when thinking is stripped**

A tool call (`tool_use`), its returned output (`tool_result`), the assistant's text, the user's text and every prompt cache breakpoint all stay in a Claude API request as it is processed, even after a new user message that isn't a tool result clears older reasoning. The thinking blocks alone are taken out. This narrow removal is how stripping of earlier thinking works on models whose default is to hold just the turn in progress. Claude Haiku 4.5 has that default, along with Claude Sonnet 4.5, Claude Opus 4.1, Claude Opus 4 and Claude Sonnet 4 where still available.